**Claude Code usage analytics**

Claude Code usage analytics provide data about the use of Claude Code, the Anthropic product that brings Claude into the terminal to write, review, and ship code. Analytics of this kind are available for the product, and the Claude Help Center describes them in an article of their own, "Claude Code usage analytics," within its Claude Code collection.